**Our internal tool isn't in the service list. Can Claude Tag still connect to it?**

It can, if the tool has an API. When you add a connection to a Claude Tag access bundle (the set of connections, repositories, domains, and plugins you attach to places in Slack), open the bundle and use `Add`. There you either pick a service or choose `Custom connector`, which covers anything with an API. The service must be reachable from the internet.

You can also limit the connection afterward. Its `Edit` option narrows what the connection may do by HTTP method and by path, so Claude Tag gets the parts of the API you allow instead of everything the credential could do. On the bundle's page the connection is listed as a connector.